Moving a Zoom cloud recording straight into S3 relies on treating the download as a stream. An axios GET to `file.download_url`, authenticated with a Bearer token and set to `responseType: 'stream'`, yields `response.data`, and that stream becomes the body of the S3 upload under an object key `key`:

```javascript
return await uploadToS3(response.data, key);
```

The function that does this is `archiveToS3`, shown in the Recording & Transcription guide of the partner-built Zoom plugin in anthropics/knowledge-work-plugins.